Checking the current state of a single Safety Case doesn't require listing them all. Given an `id` like `rvc_01Hq3Zt8KpWv5NcR2yLbXs7D`, Anthropic's beta Safety Cases API (Compliance API) returns a `compliance_review_case` object. It holds `organization_id`, `workspace_id`, `status`, `created_at`, `updated_at`, `policy_categories` such as `["cyber"]`, and an `enforcement_action` that may be `null`. Its `transcripts` list names the flagged messages, pairing an `item_id` such as `msg_01XFDUDYJgAACzvnptvVoYEL` with a `user_profile_id`. The request to send is `GET /v1/compliance/review/cases/{case_id}`.